**Preferred install method for the language server behind Claude Code's ruby-lsp plugin?**

Install it as a gem. The README of the ruby-lsp plugin, in Anthropic's claude-plugins-official repository, marks the gem route as "recommended" and gives a single command:

```bash
gem install ruby-lsp
```

This installs `ruby-lsp`, the Ruby language server that provides code intelligence and analysis for Claude Code. Check your Ruby version first, because the README lists Ruby 3.0 or later as a requirement. A second method using Bundler and a Gemfile entry is also documented, but the direct gem install is the one labeled as recommended.